**We have three Bedrock upstreams in the Claude apps gateway. I'd like to put a Bedrock guardrail on just one of them as a trial. Possible?**

Not on just one. Claude Code 2.1.281, released September 23, 2026, added `guardrail: {id, version}` on Claude apps gateway Bedrock upstreams, and the rule is to set it on all Bedrock upstreams or on none of them. With three upstreams, either all three carry the setting or you leave it off everywhere. The two fields are the guardrail's `id` and its `version`. Once the setting is in place, the gateway applies that Amazon Bedrock guardrail to every request sent through those upstreams.